Halfway through a virtual conference, the workers that process Zoom notifications crash while notifications keep coming in. Kwame, the platform engineer for the event, wants to know where those notifications should go until the workers return.

"Webhook processor down" is one of the failures in the fallback matrix of the Zoom plugin's reference "Distributed Meeting Creation and Event Processing with Fallbacks" (anthropics/knowledge-work-plugins on GitHub). The primary response is to buffer events in the queue. This works because the architecture queues all webhook events between ingress and the projection workers, on a system such as Kafka, SQS or Rabbit. The fallback is a dead letter queue (DLQ), which the reference uses for poison messages, plus a replay job. The reference topology lists a Dead Letter Reprocessor among its recovery services, and the example `replayDlq` worker moves failed messages back to a topic before acknowledging them.